**When cloudflared connects out for my Claude Platform MCP tunnel, whose servers are on the other end, Anthropic's or Cloudflare's? And is 443 enough?**

They are Cloudflare edge servers, collectively called the tunnel edge. Responsibility is split: Cloudflare operates the underlying network, while Anthropic provisions and controls the tunnel that runs over it. You may also see the phrase "the Anthropic-operated tunnel edge".

The port is 7844, not 443. For MCP tunnels (research preview), cloudflared, the connector in your network, dials these destinations:

- IPv4 range `198.41.192.0/19`
- IPv6 range `2606:4700:a0::/44`
- Port 7844, TCP and UDP

All of this is egress from your side, and no inbound port is opened.